**One call for both consumption and cost?**

*Building a weekly report on our Claude API activity. Does a single analytics endpoint return usage and cost together?*

They come from two separate lists. Usage and cost analytics is a beta resource in Anthropic's Admin API, split like this:

| Data | REST path | Python SDK | `ant` CLI |
| --- | --- | --- | --- |
| Usage | `/v1/organizations/analytics/usage` | `client.beta.organization.analytics.usage.list` | `ant beta:organization:analytics:usage list` |
| Cost | `/v1/organizations/analytics/cost` | `client.beta.organization.analytics.cost.list` | `ant beta:organization:analytics:cost list` |

A report that needs both makes both calls. The two lists serve Console and Claude Enterprise organizations alike. They are distinct from the older `GET /v1/organizations/usage_report/messages` and `GET /v1/organizations/cost_report` reports, which are legacy but still supported, aren't in the SDKs and must be called with raw HTTP.